`POST /v1/organizations/users/{user_id}/sign_out`, the beta Admin API request that signs a Claude Enterprise member out everywhere, has two error responses to plan for. A 503 calls for a retry: send the same request again until it returns 200. A 400 can carry `cannot_sign_out_primary_owner`. Scripts written for a lost or stolen device should tell these statuses apart, since the instruction to resend until success applies to the 503.